The finance team at Lena's company has replaced its old reporting plugin, but people keep using it. Emails asking everyone to uninstall it haven't worked, and new hires still find it in the list.

Claude Desktop on 3P, version 20.3155.0 or later, lets Lena retire one plugin in a plugin marketplace through the `"not_available"` level. She sets the entry's `installationPreference` to `"by_plugin"`, which gives each plugin its own level, and names the plugin under `plugins` exactly as it appears in `marketplace.json`:

```json
"installationPreference": "by_plugin",
"plugins": {
  "old-reports": "not_available",
  "*": "available"
}
```

Claude Desktop then hides `old-reports`, and it stops loading the plugin for users who already have it. Devices on an earlier version ignore the whole entry and keep their plugins, including this one, so Lena makes sure that every device is updated before she makes the change.